Covering more of a search space than one agent could manage alone is the reason Anthropic gives for putting several agents to work simultaneously, an approach it has found especially valuable in search and research. A question is first broken into independent facets, subagents then work on them concurrently, and their results are finally synthesized. Anthropic presents this pattern under the name parallelization in "Building multi-agent systems: When and how to use them," published January 23, 2026.